**What's the point of web fetch?**

*Genuinely asking. Claude already knows plenty. What does fetching add?*

The web fetch tool on Claude Platform exists to augment Claude's context with live web content. Context is the material Claude has in front of it while it answers, and "live" means content taken from the web itself. The tool gets that material by fetching specific URLs and reading what is there.

Take a museum's visitor page. A user asks your assistant about opening hours and you know the address of that page. With web fetch, the page's content joins Claude's context, and Claude can answer from what the museum has published.

One thing to keep in mind: site publishers might retain any parameters passed in the fetched URL.